# Worked example: preparing the MCP Inspector for three OAuth situations

Dana tests three remote MCP servers in the MCP Inspector web client, and each authorizes differently. She starts at **Client settings** in the header, because what she enters there is install-level: all servers share it.

**Server A has a client registration with a custom path.** The registration lists `/auth/done`, while the Inspector's default is `/oauth/callback`. Under **OAuth Redirect**, Dana sets **Callback path** to `/auth/done`, the path the authorization server redirects back to. She compares the redirect URI displayed beneath the field with the registered one.

**Server B's authorization server supports CIMD**, short for Client ID Metadata Document. Dana enters her document's URL in **OAuth Client ID Metadata Document**. The Inspector uses that URL as its client ID with authorization servers that support the mechanism.

**Server C authorizes through her company's identity provider (IdP).** In **Enterprise-Managed Authorization** she fills three fields: **Issuer**, **IdP Client ID** and **IdP Client Secret**. That alone leaves Server C unchanged, since servers opt in individually. She opens Server C's own OAuth Settings and turns on **Enterprise-managed authorization**, which routes its connection through the IdP instead of an interactive login. Servers A and B have not opted in, so they do not use it.

Afterward Dana looks at where her entries went. The callback path, the metadata document URL, the issuer and the IdP client ID were saved to `client.json`. The IdP client secret went to the Inspector's secret store.